**Member tools and their defaults**

Member tools are the individual actions bundled in the Claude API's computer toolset (`computer_toolset_20260801`), which is the current request shape for computer use. There are 17 of them, and each one starts out enabled, including `zoom`. To withhold a member from Claude, add the optional `configs` map to the toolset entry and disable that member by name:

```json
{"type": "computer_toolset_20260801", "configs": {"zoom": {"enabled": false}}}
```